An eligible LinkedIn member who wants to put up one free job while working in Claude can use a marketplace plugin made for that purpose. It covers three steps: drafting the job, reviewing it, and posting it to LinkedIn. Help is limited to eligible members and to a single free posting. In the Claude marketplace, this plugin is listed under the name LinkedIn Hiring Pro.